Claude for Government, Anthropic's platform for federal and state agencies, has no seat fees. Agencies pay for usage instead, and they do so in fixed increments. A hard not-to-exceed cap applies to that usage, which means that spend on the platform does not go beyond the amount that an agency has obligated.